What should a two-model design on Claude be measured against? The yardstick is what one model achieves alone at different costs on the traffic you actually serve. Gather it before adding a second model: sample your own requests, pick two or three effort levels, and run each level in its own session so that cache invalidation does not distort the numbers. This procedure is an effort sweep, and its curve of score against cost is the baseline that any multimodel strategy must beat.